**Letting only certain organizations sign in to Claude Duet for Mac**

Sign-in to Claude Duet for Mac can be limited so that users outside a list of organizations are kept out. An admin on Team, or on Enterprise in the app's private beta, does this by listing the organizations under `forceLoginOrgUUID` in an enforced configuration profile for the `com.anthropic.aibo.macOS` preference domain. The change isn't immediate for an app that is already running, because sign-in limits begin when Claude Duet next opens.